Mei is adding Claude to a museum's visitor app. She wants to label the pieces of her prompt, and she has been hunting for a setting or a special step that would let her do it.

The labels she needs are XML tags, names in angle brackets that show Claude what each part of a prompt is. On Claude Platform these tags are plain text, so she types them straight into the prompt string in her app's code, alongside the rest of the wording. In Python, that looks like this:

```python
prompt = f"""<instructions>
Summarize the exhibit description in two sentences for visitors.
</instructions>

<exhibit_description>
{exhibit_description}
</exhibit_description>"""
```

The angle brackets, the tag names and the slashes in the closing tags are ordinary characters that Mei writes into the string herself.